A community radio volunteer, Ingrid, wants a Zoom participant program that stays silent when it arrives and agrees whenever the host asks it to unmute.

The "Mute Bot" example in the Zoom plugin's Windows Meeting SDK guide (anthropics/knowledge-work-plugins) behaves this way. Its setup function, shown without comments:

```cpp
void SetupMuteBot() {
    IMeetingAudioController* audioCtrl = meetingService->GetMeetingAudioController();
    if (!audioCtrl) return;
    audioCtrl->SetEvent(new MuteBotAudioListener(audioCtrl));
    audioCtrl->JoinVoip();
    audioCtrl->MuteAudio(0, true);
    std::cout << "[BOT] Mute bot active - will auto-accept host unmute requests" << std::endl;
}
```

The function gets the audio controller and returns if it is null. It registers a `MuteBotAudioListener`, the class that receives audio callbacks and accepts the host's unmute requests. `JoinVoip()` connects the bot to audio, and `MuteAudio(0, true)` mutes it immediately; here the user ID 0 refers to the bot itself.